"Unlink all banks" is the option for leaving Personal Finance, Claude's beta on Pro, Max and Ultra plans in the US. Find it by opening your linked accounts: click the three-dot menu and "Manage linked accounts" on the web or Claude Desktop, or tap the gear icon on iOS or Android. Because it removes the last linked bank, the dashboard resets permanently, and widgets, their settings such as budgets, and setup answers are deleted. Claude can also be disconnected at my.plaid.com, the site that Plaid, the bank-connection network Claude uses, provides for managing your connections.